**Q: New to this, so bear with me: how do I look for a community legal skill in Legal Builder Hub and then get it installed?**

Two commands in Anthropic's Legal Builder Hub plugin (claude-for-legal repository) cover it:

```
/legal-builder-hub:registry-browser [query]
/legal-builder-hub:skill-installer [skill]
```

The first searches your watched registries, the GitHub registries of community skills that the plugin follows, for whatever you put in `[query]`. The second installs a community skill through a series of steps. It gates the skill against the allowlist, fetches it, shows you the raw `SKILL.md`, trust-checks it, runs QA, and then installs it.